**ZDR for Claude Code, CMEK, and artifacts**

Zero data retention (ZDR) for Claude Code affects where an organization can use Claude artifacts. They work in chat and Cowork, where ZDR doesn't cover them, and they aren't available in Claude Code. Customer-managed encryption keys (CMEK) are a separate configuration, and organizations that use them have artifacts available.